**What time window works best for measuring how much Claude traffic carries a user profile ID?**

Use a short, recent range, such as one day. User profile IDs are the `uprof_` values that attribute requests to end customers, and the usage endpoint of the Usage and Cost Analytics API (beta) can group by them on the Claude API and Claude Models on Google Cloud (Anthropic managed).

A long range has two problems: it can time out, and it counts traffic from before you started sending the IDs. The newest hours may also be missing, because data typically appears within 4 hours and can take up to 24 hours. Pick a window that starts after your rollout and has had time to arrive.